claude.ai connectors run on Anthropic's infrastructure and contact an MCP server over the public internet. Before any request goes out, Claude resolves the server's hostname and validates the addresses returned. One address that isn't globally routable, meaning not usable on the public internet, is enough for Claude to reject the connection before an HTTP request leaves Anthropic's network. The person connecting sees "Couldn't reach the MCP server," and nothing is recorded in the server's access logs.